**How do I catch it when a user runs my plugin's slash command with one argument and it needs two?**

Use the required-arguments pattern from the command-development reference in the plugin-dev plugin for Claude Code. A bash check confirms that both positional arguments, `$1` and `$2`, are non-empty, printing `OK` if they are and `MISSING` otherwise. The example follows that with a `$IF($1 AND $2, ...)` block that deploys when both values are present. Its error branch says that both are required and includes a usage line showing the correct invocation.

```markdown
---
description: Create deployment with version
argument-hint: [environment] [version]
---

Validate inputs: !`test -n "$1" -a -n "$2" && echo "OK" || echo "MISSING"`

$IF($1 AND $2,
  Deploy version $2 to $1 environment,
  ERROR: Both environment and version required. Usage: /deploy [env] [version]
)
```